The billing dashboard at a tutoring startup estimates spend across several Claude models. One developer hard-coded reused prompt text at a tenth of the normal input price, and the estimates now run high for some of the newer models.

The dashboard is modeling prompt caching reads, and their price differs by model, so a single multiplier is wrong. As a share of each model's base input price, a cache read costs:

- **2.5%** on Claude Fable 5.2, Claude Mythos 5.2, Claude Fable 5.1, and Claude Mythos 5.1.
- **5%** on Claude Opus 5.6, Claude Opus 5.5, Claude Sonnet 5.6, and Claude Sonnet 5.5.
- **10%** on other models, such as Claude Opus 4.6.

The fix is to store the percentage per model. Claude Opus 4.6, at $5 per million input tokens, reads from cache at $0.50, while Claude Opus 5.6, at $4, works out to $0.20.